# Hiding a shared skill without editing its file

A teammate may want to hide a Claude Code skill that is checked into a shared project repo without touching its SKILL.md. Visibility can be changed from settings rather than frontmatter, which leaves the file as it is. If the skill belongs to a plugin installed from a marketplace, this approach has no effect and `/plugin` is the place to manage it. For the shared repo skill, the setting to use is `skillOverrides`.